**The credentials file as a token handoff**

A credentials file, kept in a configuration profile, passes a Linked billing customer's OAuth access token to an agent running in a sandbox. The Anthropic SDK, Claude Code, and the Claude Agent SDK are all able to read the token from this file. Your back end writes it once before the agent starts and again right after each token refresh. The SDK picks up every newly written token without being restarted. Linked billing belongs to Claude Platform OAuth, a Beta Service whose behavior can change during the beta.